A developer runs a trivia app for pub quiz hosts. Questions about last week's football transfers come back stale, because the model stopped learning at its knowledge cutoff. The hosts also want a link that they can show when a team disputes an answer.

The Claude web search tool covers both needs. It gives Claude direct access to real-time web content, so answers can draw on information newer than the cutoff. The response also includes citations for the sources taken from the search results, which the app can display beside each answer.

In the Messages API with the Python SDK, the tool goes in the `tools` list:

```python
client = anthropic.Anthropic()

response = client.messages.create(
    model="claude-opus-5-6",
    max_tokens=4096,
    messages=[{"role": "user", "content": "What were last week's biggest football transfers?"}],
    tools=[{"type": "web_search_20250305", "name": "web_search"}],
)
print(response)
```

`web_search_20250305` is the basic version of the tool.